# Reviewer's checklist for `waypoints/03_protocol_intervention.md`

This file holds Sections 6-7 of a study protocol, written by Step 3 of the clinical-trial-protocol skill in Anthropic's anthropics/healthcare repository. The skill's README calls its protocols preliminary and says professional consultation is required. These questions compare a draft with Step 3's instructions.

**Any intervention**

- Does the draft follow the structure and regulatory requirements of the template chosen in Step 2? Its path is the `protocol_template` value in `waypoints/intervention_metadata.json`, either `assets/[name].md` or a user-provided path. The `template_source` field (`"directory"` or `"user_provided"`) serves logging and debugging only.
- Do the type, name, classification and regulatory status match the intervention metadata?
- Does it use the similar trials, dosing information and safety profiles in the Step 1 clinical research summary?
- Is it consistent with the study design, endpoints and schedule of activities in the existing draft?
- Is it comprehensive rather than brief, and specific rather than generic?

**Devices, subsection 6.1**

- Is the intended use stated?
- Does the Instructions for Use (IFU) summary include patient selection with indications, contraindications, warnings and precautions? Does it cover pre-procedure requirements, procedure steps, post-procedure care and device settings?
- Are investigator training, site staff training, certification and, if applicable, proctoring covered?

**Drugs and biologics, subsection 6.1 (if the data are known)**

- Does absorption give route-specific bioavailability, time to peak concentration (Tmax) and food effects?
- Does distribution give volume of distribution (Vd), protein binding % and tissue distribution?
- Does metabolism give CYP450 isoforms, active metabolites and drug-drug interaction potential?
- Does excretion give elimination half-life (t1/2), the renal or hepatic route and impairment considerations?
- Does pharmacodynamics give dose-response relationship, time course of effect, target engagement biomarkers and duration of action?